**New here. There's a Code Review on GitHub pull requests and a `/code-review` command. Does our hook treat them alike?**

It treats them differently. Inference hooks let a Claude Enterprise organization's AI security server allow or deny governed requests before inference runs.

Code Review (research preview) runs reviews on your GitHub pull requests. Anthropic runs it for your organization, its model calls aren't governed, and they aren't sent to your endpoint. You get the results without the transcripts.

A review that a user starts locally in Claude Code with `/code-review` is governed, so it does go to your server for a verdict.